**Keeping Bedrock and Foundry service files in step**

Paired service files in the Anthropic SDK for PHP are expected to change together unless the two platforms differ on the point in question. If a `Mantle` file in `src/Bedrock/Services/` is edited and its partner in `src/Foundry/Services/` is not, reviewers raise an "Important" finding, and the same holds in the other direction. This pairing rule belongs to `REVIEW.md` in the anthropics/anthropic-sdk-php GitHub repository.